**All my Managed Agents sessions look alike in the logs. Can I name them, or tag them with my own IDs?**

Both are possible through optional parameters on session creation. `title` is a string holding a human-readable name, and it appears in logs and dashboards. `metadata` is an object of key-value pairs that you supply, with a maximum of 8 keys. In the TypeScript SDK:

```ts
const session = await client.beta.sessions.create({
  agent: agent.id,
  environment_id: environmentId,
  title: "Auth module review",
  metadata: { project: "auth" },
});
```

The `project` key is only an example, since you choose the keys yourself. Use `title` for a label that people will read and `metadata` for your own identifiers. Both fields are returned on the session object and can be changed with a session update.